After a fallback moves a conversation from one Claude model to another, the new model may be unable to read the earlier thinking blocks. The API's model check then drops those blocks instead of rejecting the request. The resulting entries are normal after a switch, are not billed and call for no fix; a harness problem under preserved thinking shows up as `prefix_binding_mismatch` instead. Drops are silent unless the request carries the `thinking-binding-controls-2026-08-01` beta, without which the response has no `input_transformations`. The harmless entry is named `model_binding_mismatch`.